**Worked Example: Wrapping AWS Step Functions Under MCP's SEP-1686 Design**

This example follows SEP-1686 (Tasks), the Model Context Protocol (MCP) proposal created 2025-10-20 and preserved as a historical record of the experimental tasks feature in the `2025-11-25` specification. In that design, a task lets a client start a request and fetch its result later, and the client chooses the task ID.

An MCP server exposes a tool that starts an AWS Step Functions execution.

1. A client sends a `tools/call` request with task metadata in `_meta`, using the ID `"client-abc-123"`.
2. The server hands the work to Step Functions. It does not need to block the initial request/response cycle while the background system works. It acknowledges the request immediately and sends `notifications/tasks/created` once the background system confirms that the task exists. The proposal calls this fire-and-forget processing.
3. Step Functions identifies the run by its own execution ARN, so the server records which ARN belongs to which client ID:

| Client task ID | Internal identifier |
| - | - |
| `"client-abc-123"` | `"arn:aws:states:...:exec-xyz"` |

4. The record goes into persistent storage, typically a simple key-value store, and stays there for the task's keepAlive duration, the value in the task metadata that governs how long the result is retained.
5. When the client calls `tasks/get` for status or `tasks/result` for the outcome, the server looks up the ARN from the client's ID.
6. If the client sends `notifications/cancelled`, that message names the original request ID, not `"client-abc-123"`. The task associated with that request then moves to `cancelled` status.

SEP-1686 regarded the mapping as minor next to the overall integration effort, since such a server likely already runs a database or key-value store that can hold it.